An industrial systems integrator outside Dallas is one of the businesses described in Lina Ochman's September 10, 2026 article on Anthropic's Claude SMB Tour workshops. According to Ochman, its field technicians photograph an unlabeled part on the shop floor and Claude identifies it in seconds. She describes this as a formerly manual process that used to take hours.